On a turn without any tool call, a PHP loop over the Claude SDK's tool runner (beta) should leave the runner's state alone, because untouched state is what allows iteration to finish. `pushMessages()` flags the state as mutated, so it must run only on turns that produced results to send back.

```php
foreach ($runner as $message) {
    $toolResults = [];
    // add one tool_result array per BetaToolUseBlock
    if ($toolResults !== []) {
        $runner->pushMessages(
            ['role' => 'assistant', 'content' => $message->content],
            ['role' => 'user', 'content' => $toolResults],
        );
    }
}
```

The emptiness test `$toolResults !== []` separates the two kinds of turn.